The full 4D workflow, made up of Delegation, Description, Discernment, and Diligence, can be applied to the work an educator does every day, according to Claude Academy's AI Fluency for K-12 Educators course. The course adds that the 4Ds become invisible when they are used well. At that point they stop feeling like a framework being followed and feel like how the educator works.